A book-club app needs several study notes about one novel, none of them urgently, and each prompt includes the whole text. Claude's Message Batches API suits the asynchronous work. Prompt caching, which reuses content marked with `cache_control`, suits the repeated book.

In the Python SDK, each `Request` pairs a `custom_id` with `MessageCreateParamsNonStreaming` parameters. All requests share one `system` list, and only the ID and user message differ:

```python
import anthropic
from anthropic.types.message_create_params import MessageCreateParamsNonStreaming
from anthropic.types.messages.batch_create_params import Request

client = anthropic.Anthropic()

system = [
    {"type": "text", "text": "You analyze literary works."},
    {
        "type": "text",
        "text": "<the entire contents of Pride and Prejudice>",
        "cache_control": {"type": "ephemeral"},
    },
]
tasks = {
    "my-first-request": "Analyze the major themes in Pride and Prejudice.",
    "my-second-request": "Write a summary of Pride and Prejudice.",
}

message_batch = client.messages.batches.create(
    requests=[
        Request(
            custom_id=custom_id,
            params=MessageCreateParamsNonStreaming(
                model="claude-opus-5-6",
                max_tokens=1024,
                system=system,
                messages=[{"role": "user", "content": prompt}],
            ),
        )
        for custom_id, prompt in tasks.items()
    ]
)
```

The identical cached block makes hits more likely, though batches provide them on a best-effort basis.